**NVIDIA GPUs on SSH-connected Linux machines in Claude Science**

NVIDIA GPU access over SSH lets Claude Science code use the GPUs of a Linux machine you connected from the Claude desktop app. It requires app version 19.9903 or later. There are two situations that call for a different approach: the machine is a cluster, or the code can't reach the GPU. In either one, ask Claude to use plain SSH commands for the GPU work. Shell commands over SSH run as you, with no sandbox.